`main.log` is the Claude Desktop log that usually gives the reason when nothing migrates from a cloud provider to Claude Enterprise, since Claude displays no error on screen. Causes to check include `importThirdPartyHistoryIntoOrgUUID` not arriving as a device policy and the user signing in to another organization. Claude may also have opened with the cloud provider instead of asking for a Claude Enterprise sign-in. If the cloud provider keys were removed, one is still set. If they were kept, the user hasn't clicked **Or sign in with Claude.ai** yet.